# Reading the Account tab in Claude for Government

Anyone with a Claude for Government account has an **Account** tab. It answers two questions: who you are signed in as, and what access you have been given. The tab is a display of your details and not a form for editing them. Everything on it is read-only, so a wrong value is corrected by asking the person responsible for that field.

Four fields appear on the tab: **Email**, **Organization**, **Role**, and **Seat tier**. Email and Organization identify you and place you within your agency. Role and Seat tier describe your access.

## The Role field

A role states what you are allowed to manage. Claude for Government has three of them:

- **User.** A person with this role can use Claude but does not administer anything.
- **Owner.** An owner can manage the organization's users, its seats, and its settings.
- **Primary Owner.** This role is the same as Owner, with a few additional safeguards.

The main dividing line runs between User and the two owner roles, since the first carries no administrative duties and the other two cover the same three areas of management.

Suppose you expect to manage your colleagues' seats and the Account tab shows **User** in the Role field. That value explains why you have no administrative access. Because the field can't be edited on the tab, the next step is to ask your organization's owner, who is the contact for a role that looks wrong.